A team making a market research dashboard upgraded its Claude web search tool to a newer version, and its trace viewer now shows unfamiliar blocks. The team wants to group each search under the step that triggered it.

The extra blocks come from dynamic filtering, in which Claude writes and runs code that filters search results before they reach the context window. It is offered by `web_search_20260209` and later, with Claude 4.6 and later models and Claude Mythos Preview. Microsoft Foundry and Claude Models on Google Cloud (Google managed) offer only `web_search_20250305`, without it.

When a search takes this route, the Messages API response also holds result blocks from the code execution tool. Every nested pair of `server_tool_use` and `web_search_tool_result` blocks has a `caller` field that identifies the code execution call behind it. The viewer can group searches by `caller` and show each group beneath the matching code execution call.